Topics, found in Settings > Your Claude, is the list of everything Claude remembers. A user can edit any item in that list or delete it. The list belongs to Claude's Memory feature, which works across chat and Cowork in the cloud, and the Claude changelog names it as the place where remembered items appear.